**My system prompt is a template with `today` filled in on every call. Where should that value live for Claude Mythos 5.1?**

State it in the newest turn. Claude Mythos 5.1 has preserved thinking, so each thinking block you return is checked against its prefix: `system`, `tools`, and every earlier message.

A date in the system prompt changes at midnight. At that moment the prefix of the thinking already in the conversation changes too, that thinking becomes invalid, and the next request can fail. An append-only app keeps the system prompt as first built and gives the new date in a message at the end. Treat any other value that shifts during a conversation, such as a mode, the same way.